**If I append a system message mid-chat, am I turning on some stateful feature that falls outside zero data retention?**

You aren't. Mid-conversation system messages are eligible for zero data retention (ZDR), with restrictions that apply to Covered Models. They are a request-shape capability of the Claude Messages API: a `{"role": "system"}` message is one more entry in the `messages` array of your request. It flows through the standard inference path, and nothing is stored server-side after the response.

The caveat is the model. Because restrictions apply to Covered Models, confirm whether the model you call is one of them. The feature itself is available only on supported models, such as `claude-sonnet-5-6`.